`Your API key can delete this kind of` is the opening of a 403 message that the Claude Compliance API can return, with no error code, for a project or file delete in the new projects experience. It signals that the key is able to delete only in its own organization and that this organization does not hold the project. Send the request again using a key that covers only the project's organization.